**Forum thread: "We never touch history, so why does the check fail?"**

**Question.** Our tutoring bot runs on Claude Haiku 5.5 through the Claude API. There is no truncation or summarizing anywhere in our code, but earlier reasoning keeps getting lost mid-conversation.

**Accepted answer.** Claude Haiku 5.5 has preserved thinking, which means a replayed `thinking` block must sit after the same conversation that its `signature` recorded. Indirect changes count, and three are easy to miss:

1. The system prompt is rendered again for each request and comes out different.
2. A plugin connects partway through and the tool list gets longer.
3. Messages pass through your app's own message types and lose something on the way back.

None of these feels like editing history, but each one changes what you already sent.

What you describe, losing the reasoning after the edit point, is the `drop_block` outcome. The other possible outcome is `error`, where the request fails.

**Follow-up.** We sometimes route a conversation to another model. Is that the same failure?

**Reply.** It is a different check. The `signature` does record which model produced the block, but whether the current model can read that block at all is decided by a model check, independent of the conversation match. Investigate the two separately.

**Follow-up.** Is there tooling?

**Reply.** Two `/claude-api` subcommands. `migrate` explains the check and lists the append-only form of each edit. Since your harness already exists, `preserved-thinking-migration` is the one that does the work: it scans, measures, fixes and measures again.